Devon supports three customers, each represented by a user profile in his company's Anthropic organization. To check their storage setups, he downloads every entry the organization has and throws away the ones belonging to other profiles.

The beta List External Storage endpoint of the Claude API, `GET /v1/organizations/external_storage`, can do that filtering. Its optional `user_profile_ids[]` query parameter takes an array of user profile IDs, which start with `uprof_`, and returns only External Storage bound to one of them.

```bash
curl -G https://api.anthropic.com/v1/organizations/external_storage \
    --data-urlencode 'user_profile_ids[]=uprof_01SDCCSbTxrXDpWc1phhtcfK' \
    -H 'anthropic-version: 2026-10-21' \
    -H 'anthropic-beta: efs-2026-10-01' \
    -H "Authorization: Bearer $ANTHROPIC_API_KEY"
```

The parameter accepts at most 10 entries per request. Repeats count toward those 10, so Devon should remove duplicate IDs before building the list.